tinyshop is a made-up small shop service that serves as sample data in Anthropic's claude-cookbooks repository on GitHub. It sits at `managed_agents/example_data/pr_review/tinyshop` and covers a catalog, stock, orders, coupons, payments, shipping, emails and reports. Next to its code is a file called `RULES.md`, titled "Rules the code must keep", which lists 35 numbered rules for the sample code.